**Filling in an HTTP step for Security posture**

*Total beginner. My automation tool has boxes for method, URL and headers. What goes in each to pull Security posture results from Anthropic's Compliance API?*

Choose `GET` as the method. The URL is `https://api.anthropic.com/v1/compliance/organizations/{organization_id}/security_posture`, with your organization's UUID in place of `{organization_id}`. Add two headers: `x-api-key`, holding your Compliance Access Key, and `anthropic-version`. Here is the same call in cURL, with the key read from an environment variable:

```bash
curl --fail-with-body -sS \
  "https://api.anthropic.com/v1/compliance/organizations/91012d09-e48b-438e-a489-1bebfd8fa6f9/security_posture" \
  -H "x-api-key: $ANTHROPIC_COMPLIANCE_ACCESS_KEY" \
  -H "anthropic-version: 2026-10-21"
```

If the tool has a box for query parameters, leave it empty, because any query parameter makes the request return 400.